**Worked example: a first session with browser-use-demo**

A developer has configured the browser-use-demo quickstart from Anthropic's claude-quickstarts repository and plans to edit its code as she experiments. She therefore starts it in the development mode, whose file watching auto-syncs changes:

```bash
docker-compose up --build --watch
```

Without that need, `docker-compose up --build` would be the command to use.

She opens the main Streamlit UI at http://localhost:8080 in one tab and the NoVNC view at http://localhost:6080 in another, so that she can see the browser. Pointing any VNC client at localhost:5900 would be a further way to connect.

Her first prompt comes from the README's list of examples: "Navigate to news.ycombinator.com and tell me the top 3 stories". The demo's custom browser tool offers what such a task calls for. Navigation control browses URLs and manages history, DOM access reads the page's structure with element references, and text extraction gets all the text content of a page. For pages with inputs, the tool also sets form values directly.

Next she wants to run a search. The README notes that the current Playwright implementation hits CAPTCHAs when searching Google.com and recommends specifying the website in the prompt, so she asks Claude to navigate to Anthropic.com and search there.

She stops short of any task that needs a login. Although the browser runs in an isolated container, the README says not to enter personal credentials or sensitive information, since this is a demonstration tool. It also advises caution about which websites are visited, as some may have anti-automation measures.